A camping-gear rental shop has a web widget and an SMS bridge, and each has grown its own logic for choosing between a short request and a full resend. Message threads, the beta on Claude's Messages API (`message-threads-2026-08-12`), are easier to manage by hand when that choice lives in one Python function whose callers supply only the new turn:

```python
from anthropic.types.beta import BetaMessage, BetaMessageParam

def send(new_messages: list[BetaMessageParam]) -> BetaMessage:
    ...  # continue, else create or replay, else no thread

send([{"role": "user", "content": "Do you rent four-person tents?"}])
reply = send([{"role": "user", "content": "What about sleeping bags?"}])
```

Inside, `send` calls `claude-opus-5-6` through `client.beta.messages.create` in one of four ways: creating a thread on turn one, continuing from the latest response id, replaying the stored history into a new thread, or falling back to a request without `thread`. Callers receive a `BetaMessage` whichever path ran.